Productivity reporting built on the Claude Code Analytics API commonly takes three forms. Executive dashboards give a high-level view of Claude Code's impact on development velocity. Developer productivity analysis follows individual and team metrics over time. AI tool comparison exports the metrics so that Claude Code can be compared with other AI coding tools, such as Copilot and Cursor. All three draw on daily aggregated data from this Admin API endpoint.